**Reply to a help-desk request: "Can we just limit the plugin to a group?"**

Thanks for asking before changing anything. You want a plugin to stop loading in Claude's Slack sessions, and you proposed limiting it to a small group of members in its installation settings.

That setting won't reliably do it. When a plugin is in a Claude Tag Bundle, which loads plugins for the Slack channels and workspaces that it's attached to, the plugin can keep loading while it's limited to a group. Setting it to `not_available` has the same gap.

The group limit also matters if you later change your mind. The Claude Tag API (beta, for Claude Enterprise organizations only) can't add some removed plugins back to a Bundle, and a plugin limited to a group of members is one example. Organizations with restricted changes might not be able to add back any plugin. Please confirm that the removal is what you want.

If it is, we'll work in this order:

1. Drop the plugin from the lists that our pipeline sends, so that it doesn't return.
2. List our Bundles, read their plugins, and remove it from each Bundle that has it.
3. Switch to claude.ai for any Bundle that the API refuses to change.
4. Stay in claude.ai to check attachments that the Bundle listing can miss, including all of Slack, a workspace, and a channel where an admin or a member added it.

Your team may still see the plugin in a session that started before the removal, because a running session might keep it.